Two different tools can pause the anthropics/commerce-agents merchant agent on Managed Agents for confirmation, `apply_change` and `save_memory`, so the portal must look at the tool name to decide how to respond. For a staged change, the operator answers on the preview card already showing it, the portal sends that answer as `user.tool_confirmation`, and on its arrival the server applies the change. The portal learns that one of these `always_ask` tools is waiting from a `session.status_idle` event carrying `stop_reason: requires_action`.